**Reporting an unclear paragraph in the C# SDK docs**

A technical trainer preparing a course on calling the Claude API from .NET reads the guide for the official C# client and finds a paragraph that will confuse her students. She wants to suggest better wording but does not know where the suggestion should go.

The documentation for the Anthropic SDK for C# lives on Anthropic's docs site, at platform.claude.com/docs/en/api/sdks/csharp. The SDK's code is in the GitHub repository anthropics/anthropic-sdk-csharp, and that repository's CONTRIBUTING.md gives one instruction for documentation: "To suggest changes, open an issue." The trainer therefore opens an issue that names the page, quotes the paragraph and proposes the clearer text.